**Checking telemetry destinations from a shell with an API key**

A developer who has an API key in the `ANTHROPIC_API_KEY` environment variable can view the organization's telemetry destinations from a terminal with one curl command against `api.anthropic.com`. The key is passed in an `Authorization: Bearer` header alongside the version header.

```bash
curl https://api.anthropic.com/v1/organizations/telemetry_destinations \
    -H 'anthropic-version: 2026-10-21' \
    -H "Authorization: Bearer $ANTHROPIC_API_KEY"
```

This request reaches the Claude API's beta List Telemetry Destinations endpoint, which answers with the destinations ordered newest first.